A nightly job at a dental-scheduling software vendor already plans the Claude Platform configuration to spot hand-made edits, and its author asks whether one command covers everything. With the Anthropic Terraform provider (`anthropics/anthropic`), a second command belongs on the same schedule:

```bash
terraform plan
terraform plan -refresh-only
```

The first catches drift, meaning changes made outside Terraform. The refresh-only run is there because it shows a federation rule that someone enabled in another workspace.

That view has a time limit. The change appears only if no `terraform apply` has run since it was made. For a team that applies several times a day, a clean refresh-only result therefore doesn't prove that nobody enabled a rule elsewhere, since an apply might have come between the change and the check.